A membership script for a Claude Console organization can go out with the wrong credential even though its code is correct. The cause to check is an API key still sitting in the shell's environment: given both a key and an access token, the Claude SDK and the `ant` CLI choose the key. Admin API calls that send invites, or that add, change or remove members, are meant to run on the token. The fix is to clear `ANTHROPIC_API_KEY` and leave the token in `ANTHROPIC_AUTH_TOKEN`.

```bash
unset ANTHROPIC_API_KEY
```